Someone working over SSH, or on a Linux machine that has no display, can complete a sign-in to their organization's gateway through its identity provider by using `/login`, as of Claude Code 2.1.335. For Linux machines that do run a desktop, that version added two other things: the `/desktop` slash command and the `claude --desktop` command-line form.